The debug panel of a browser extension is supposed to log every address its Claude-powered sidebar opens. Each log line comes out blank, because the code looks for the address in the first event that announces the call.

In a streamed Messages API response, a call to the web fetch tool, which retrieves webpages and PDFs, is spread across events. It opens with `content_block_start`, holding a `server_tool_use` block that identifies the call by `id` and `name`. The URL follows in a `content_block_delta` event whose delta has type `input_json_delta`, with the JSON text in `partial_json`:

```sse
event: content_block_start
data: {"type": "content_block_start", "index": 1, "content_block": {"type": "server_tool_use", "id": "srvtoolu_xyz789", "name": "web_fetch"}}

event: content_block_delta
data: {"type": "content_block_delta", "index": 1, "delta": {"type": "input_json_delta", "partial_json": "{\"url\":\"https://example.com/article\"}"}}
```

The panel should note the block when `name` is `web_fetch`, then read the URL from the `partial_json` text that follows, here `{"url":"https://example.com/article"}`.